**`{"type": "ephemeral"}` on the closing tool definition**

`"cache_control": {"type": "ephemeral"}` sets a prompt caching breakpoint in the Claude Messages API. When it sits on the final entry of the `tools` array, it covers that tool and every tool defined ahead of it, and the API stores them together as one cached prefix. The response's `usage` block shows the effect. On the first call, the token count of all the definitions is reported in `cache_creation_input_tokens`. Later calls report those tokens in `cache_read_input_tokens` instead, provided that they arrive within the cache lifetime, which is 5 minutes by default.